**Q: I keep seeing "Claude for Financial Advisors" mentioned. That's a special finance model with its own app, right?**

It is neither a new model nor a separate app. Claude for Financial Advisors is a plugin, meaning a bundle of skills, and you install it from the plugin directory inside Claude. Anthropic describes the plugin as tuned for an advisory practice. It comes with connections to the systems advisors already use and with ready-made workflows for meeting prep, follow-up, portfolio reviews and compliance checks. A guided setup is also part of the package. You keep working in Claude and add the advisor skills to it.